# Decision guide: which Claude Desktop key governs tools and approvals?

Several managed configuration keys in Claude Desktop affect tools, and each answers a different question. Start from what you want to control.

**Should persistent tool approvals be allowed?** Use the boolean `mcpPersistentAlwaysAllowEnabled`, described as "Allow persistent tool approvals". It first shipped in v1.24012.9 (2026-07-24). That name is the MDM key for plist or registry deployment, while a local file or bootstrap configuration uses this JSON:

```json
{
  "mcp": {
    "persistentAlwaysAllowEnabled": true
  }
}
```

**Should a plugin's tool prompt once per session?** The relevant field is `orgPluginSettings[].tools.permission`, which began accepting `ask-session` in v1.21459.0 (2026-07-14). Do not expect fewer prompts on that release. The value was accepted but worked the same as `ask`, with a prompt on every use, because the once-per-session approval flow had not been enabled yet.

**Should Desktop Extensions load at all?** Desktop Extensions are `.dxt` and `.mcpb` files, and `isDesktopExtensionEnabled` gates them. Release v1.19367.0 (2026-07-07) flipped its default from `true` to `false`. To have them load on that release, enable the key explicitly; to keep them off, the new default was enough.

**How long may a managed MCP server take to come up?** An MCP (Model Context Protocol) server listed in `managedMcpServers` has to start and list its tools. The integer subfield `managedMcpServers[].startupTimeoutSec`, also added in v1.19367.0, is the longest wait in seconds for both of those things. It concerns timing and is the subfield to look at for a server that starts slowly.